**`SpareProcess` (alpha)**

`SpareProcess` is an alpha handle returned by `prewarm()` in the TypeScript Agent SDK, v0.3.282 or later. It represents a started Claude Code process that isn't bound to a session yet and can be claimed once. The interface extends `AsyncDisposable` and has four members: `claim()`, `claimed`, `exited` and `close()`.

```typescript
interface SpareProcess extends AsyncDisposable {
  claim(params: {
    prompt: string | AsyncIterable<SDKUserMessage>;
    options: ClaimOptions;
  }): Query;
  readonly claimed: Promise<{ cwd: string; sessionId: string; parkedMs?: number; sdkMcpSettled: boolean }>;
  readonly exited: Promise<void>;
  close(): void;
}
```